Suppose an application has built its `Anthropic` client with `max_retries=5` and now needs to call a path that has no typed method in the Anthropic Python SDK. The same client can make that request, and its retry configuration and other client options stay in effect. The call goes through the method named after the HTTP verb: `client.get` for a GET, `client.post` for a POST, and likewise for other verbs.